An application that writes a new cache entry on every Claude API request but never reads one may have its marker in the wrong place. This happens when requests share a big fixed preamble (instructions, few-shot examples, retrieved documents), end in a different question each time, and are marked at the very end of the prompt. Prompt caching is a prefix match, so including the changing question makes every entry unique. The fix is to move the `cache_control` breakpoint back to where the shared material stops.